# Code review: a shell call that reveals an MCP tunnel token

A pull request for a brand-new tool adds this call to Reveal Tunnel Token, the deprecated Claude Admin API endpoint that returns an MCP tunnel's connection token.

```bash
curl https://api.anthropic.com/v1/organizations/tunnels/$TUNNEL_ID/reveal_token \
    -X POST \
    -H 'Content-Length: 0' \
    -H 'anthropic-version: 2026-10-21' \
    -H 'anthropic-beta: mcp-tunnels-2026-05-19' \
    -H "Authorization: Bearer $ANTHROPIC_API_KEY"
```

**Request shape: correct for this endpoint.** The command sends an empty POST, with `Content-Length: 0` and no body. `$TUNNEL_ID` fills `tunnel_id`, the only path parameter, which is a string holding the ID of the Tunnel. The `anthropic-beta` header is present, and the `anthropic-version` header, though optional, is set as well.

**On the question about `-X POST`.** The author asked why a call that only reads a value is not a GET. The endpoint is exposed as POST so that the token does not show up in intermediary access logs.

**Error handling: missing.** The command treats every response as a success. This endpoint can answer with HTTP 403 and `sandbox_egress_restricted` in `error.details.error_code`, and it can return the general HTTP errors as any method can. The tool should check the status and that field before looking for a token.

**Choice of endpoint: blocking.** This tool is a new integration, and the endpoint is superseded and will be removed after a migration window. New integrations should use `/v1/tunnels` on the Claude API. That change requires the header `anthropic-beta: mcp-tunnels-2026-06-22` in place of the `mcp-tunnels-2026-05-19` value above, and a WIF token that carries the `workspace:manage_tunnels` scope.

**Verdict:** changes requested. Rebuild the tool on `/v1/tunnels` and add error checks.